**I have around a dozen connectors active in Claude. Any way to control how they all load into a chat?**

Yes, the Tool access setting controls how connectors load in a Claude conversation. To find it, click the "+" button in the lower left corner of the chat (or type "/"), hover over "Connectors," and then go to "Tool access" and pick a mode.

Auto is the default, and it works well for most users. Anyone with 10 or more connectors active should consider switching to On demand, which gives conversations more room. With about a dozen active, you're past that threshold, so On demand is worth trying.